A developer maintains two services that call the Claude Messages API. One uses the Anthropic SDK, and its traces nest neatly under the checkout flow. The other sends raw HTTP requests, and its Claude spans float with nothing above them.

The parent rules for the OpenTelemetry span `anthropic.messages.create` account for both. The SDK's span takes as its parent whichever span is current in the application when the method is called, and it has no parent if none is current. Its child is the API span for the same request. The API's span takes its parent from the request's `traceparent` header, which points to the SDK span when the SDK made the request. With no such header, the API span has no parent. To connect the raw HTTP service, he sends a `traceparent` header with each request.